# Code review: a cleanup script for Bedrock memory stores

A teammate submitted this shell command to remove an unused memory store through the Claude API's beta Delete a Memory Store endpoint on Amazon Bedrock:

```bash
curl https://bedrock.$AWS_REGION.amazonaws.com/v1/memory_stores/$MEMORY_STORE_ID \
    -H 'anthropic-version: 2026-10-21' \
    -H 'anthropic-beta: managed-agents-2026-04-01' \
    --user "$AWS_ACCESS_KEY_ID:$AWS_SECRET_ACCESS_KEY"
```

**Path.** The regional host `https://bedrock.$AWS_REGION.amazonaws.com` is right, but the path has lost its first segment. On Amazon Bedrock it is `/anthropic/v1/memory_stores/{memory_store_id}`, which makes the full address `https://bedrock.$AWS_REGION.amazonaws.com/anthropic/v1/memory_stores/$MEMORY_STORE_ID`.

**Method.** Nothing in the command says DELETE. This endpoint is called with the HTTP DELETE method, so add `-X DELETE`.

**Authentication.** The `--user` line matches Anthropic's example for this endpoint, but that example authenticates with AWS Signature Version 4 and has two more pieces. It passes `--aws-sigv4 "aws:amz:$AWS_REGION:bedrock"` and sends the session token in an `x-amz-security-token` header.

**The ID variable.** `$MEMORY_STORE_ID` fills the one path parameter, `memory_store_id`, a string that looks like `memstore_...`. Deleting a store can't be undone, so print the value and have the operator confirm it before the call runs.

The lines to add or change are these:

```bash
curl https://bedrock.$AWS_REGION.amazonaws.com/anthropic/v1/memory_stores/$MEMORY_STORE_ID \
    -X DELETE \
    --aws-sigv4 "aws:amz:$AWS_REGION:bedrock" \
    -H "x-amz-security-token: $AWS_SESSION_TOKEN"
```

Keep the two Anthropic headers and the `--user` option from the original alongside them.